**Is there a wildcard for blocking all MCP tools at once? I have a lot of servers connected.**

There is. Deny rules in the Claude Agent SDK accept tool-name globs, so one entry covers every MCP tool across all of your servers:

```python
disallowed_tools=["mcp__*"]
```

The broadest pattern is `"*"`, which matches every tool, as in `disallowed_tools=["*"]`. TypeScript uses the option name `disallowedTools` for the same list.

Don't carry these two patterns over to the allow list. In `allowed_tools`, a glob has to follow a literal `mcp__<server>__` prefix naming one configured server, so `"*"` and `"mcp__*"` are ignored there and auto-approve nothing.